# Self-test: names, versions, and required values for a Kubernetes upgrade

These five problems concern upgrading self-hosted Claude Managed Agents on Kubernetes to 0.20.0.

**1. An install on 0.15.0 has a server Deployment called `cma-onprem`. What does `earlierNames` get?**
`true`, in the server values file. A Deployment called `cma-server` gets `false`. `helm upgrade` requires the value, it should be kept for later upgrades, and `true` means that commands use the earlier object names.

**2. How is the server Deployment's name found?**

```bash
server=$(kubectl -n cma-server get deployment -l anthropic.com/role=server -o jsonpath='{.items[*].metadata.name}')
echo "$server"
```

If nothing prints, verify that `kubectl` points to the intended cluster. The variable is used later to stop the servers, after the dispatcher (which manages sandboxes) and the sandboxes are down:

```bash
kubectl -n cma-server scale deployment/$server --replicas=0
kubectl -n cma-server wait --for=delete pod -l anthropic.com/role=server --timeout=90s
```

**3. A monitoring alert names a `cma-onprem` command. Does it need attention?**
Yes. The name became `cma-server` in releases after 0.15.0, so alerts, scripts, and imports that name a command or an SDK helper package must change.

**4. An install on 0.14.0 has three sandbox values files and wants the old egress default. What goes where?**
All three files need `egress.mode`, which `helm upgrade` requires when starting from 0.14.0 or earlier. The old default is kept with `publicInternet`, along with `egress.clusterCIDRs` and `egress.cmaServer`.

**5. Which installs need the 0.13.0 archive?**
Those on a release earlier than 0.13.0. They also follow the `CHANGELOG.md` inside that archive.